`javap`, pointed at the Anthropic Java SDK's jar with `-classpath`, shows the members of a class given by its full name under `com.anthropic.models`. It pairs with `jar tf`, which lists what the `anthropic-java-core` jar contains so that `grep -i` can filter the list by a search term. Both commands are fast enough for routine lookups while writing Claude API code in Java, when the exact name of a class or builder method is unknown.

```bash
jar tf <anthropic-java-core jar> | grep -i <term>
javap -classpath <jar> com.anthropic.models.messages.MessageCreateParams
```